**Q: My code does `data["index"]` on each event while Claude's text streams in, and it crashed mid-sentence on a web search request. What hit me?**

A `ping` event is the likely cause. It has no `index`, and it can arrive between the deltas of a text block. Anthropic's Claude Opus 5.6 web search example for the Messages API has one just before the closing period of the first sentence:

```sse
event: ping
data: {"type": "ping"}

event: content_block_delta
data: {"type":"content_block_delta","index":0,"delta":{"type":"text_delta","text":"."}}
```

Text blocks, whether before or after the search, open with a `content_block_start` containing `{"type":"text","text":""}`. They are then filled by `text_delta` deltas that carry the block's `index`. Check the event's `type` first, and append text by `index` only for those deltas.